**Showing progress without showing reasoning on Claude Opus 5.6**

An agent interface may want to tell users what Claude Opus 5.6 is doing between tool calls without displaying its reasoning. A beta Messages API option covers that case by summarizing each progress update (the longer text the model produces between calls) and nothing of the reasoning. To enable it, send the beta header `thinking-display-updates-2026-08-18` and set `display` to `"updates"` within `thinking`:

```json
"thinking": { "type": "adaptive", "display": "updates" }
```